Critical insights can end up buried in transcripts and notes, and the work that produces those materials takes qualitative market researchers an immense amount of time: in-depth interviews, focus groups, transcription, analysis and reporting. This account of the researchers' difficulties comes from Anthropic's customer case study on Quillit, the qualitative research product that Civicom developed and that uses Claude.